**When an organization agent's report still meets a person's plugin**

Two situations let a report connected to an organization's agent travel through the tier of personally installed plugins in Claude Code. One arises when a person writes a skill or command with an `agent:` that names the organization's agent: a fork takes its `provider` from the skill or command, so the subject counts as `user`. The other is a fork of the organization's agent itself, which counts as `core`. Neither reads as the organization's `prepend` or `append` tier, so the hold that the sec-default mod places on `agent.report` does not cover them.